When a member uploads an image and a beta file check in Claude Enterprise Inference hooks covers it, Microsoft Purview labels reveal nothing, because Anthropic doesn't read them from that kind of file. Text files are in the same group, and a labeled document wrapped in a ZIP file can land there by a person's choice. The verdict from the AI security server has to rest on the remaining fields of the file frame, plus the content when it is sent. The frame signals this case with `not_applicable` in `sensitivity_labels.type`.